**Pointing a Claude Code skill at files in the project**

A Claude Code skill may be installed in one place, such as `~/.claude/skills/`, while the script it needs belongs to the project being worked on. The reference should then follow the project and ignore the skill's install location. Start the path with `${CLAUDE_PROJECT_DIR}`, as in `${CLAUDE_PROJECT_DIR}/.claude/hooks/helper.sh`. The variable usually resolves to the directory where the session was started. For files bundled with the skill itself, `${CLAUDE_SKILL_DIR}` is the matching variable.